Usage limits apply to Claude, Anthropic's AI assistant. According to a footnote on the claude.com homepage, three things decide how fast a user reaches a limit: the model they use, how long their chats are, and how large their files are.